It is earnings season, and Mei, an analyst at an investment firm, has a spreadsheet whose growth assumptions were set months ago. She needs recent numbers and a sense of where the sector is heading before she revises them.

Claude's web search, which lets Claude search the internet for up-to-date information, was pitched for work like hers. Anthropic's March 2025 announcement said financial analysts can use it to assess three kinds of material: current market data, earnings reports and industry trends. The purposes Anthropic gave were making better investment decisions and informing financial model assumptions. Mei would ask Claude about those inputs and, because Claude provides direct citations for information it takes from the web, check each source before changing her model.